**Q: I'm admin on my fork. Why can't I trigger Claude's review on a pull request from it to the upstream project?**

On a pull request from a fork, Code Review counts your permission on the base repository, meaning the one the pull request targets. Being admin on the fork doesn't help. To start a review with `@claude review`, you need write, maintain, or admin permission on that base repository.

Unless the pull request is your own, Claude can answer with this tip: "No review was started: manual reviews can only be requested by someone with write access to this repository." On your own pull request, don't count on that reply as a signal. Either way, ask someone who has write access to post the `@claude review` comment instead.